**CPT codes flagged as pending verification**

A CPT code marked as pending verification, in Claude for Healthcare, is one that was proposed from model knowledge and still has to be checked against the user's own licensed CPT source. That flag is applied when the optional `cpt_codes` connector has not been configured. The standalone `cpt` skill takes this same posture, and the behavior is documented in the README for Anthropic's `procedure-coding` skill in the anthropics/healthcare repository.